Each morning a developer at a crossfit-gym scheduling app logs in to a server and starts, by hand, the process that runs her Claude agent's commands. On days she forgets, requests wait until she notices.

That process is an environment worker for self-hosted sandboxes in Claude Managed Agents (beta, header `managed-agents-2026-04-01`). A `self_hosted` environment acts as a work queue, and a session stays queued rather than failing when no worker is connected, which explains the waiting.

She can replace the manual habit by choosing a deployment pattern. One example is an always-on worker that keeps serving the queue. Another is workers that webhooks trigger. The `ant` CLI and the Python, TypeScript, and Go SDKs ship prebuilt workers, although on Claude Models on Google Cloud (Anthropic managed) you write your own.